**Questions and answers: locating and parsing Message Batch output**

These answers cover the Message Batches API, the Claude API's way of processing large volumes of Messages requests asynchronously.

*How can I see the batches that I have?*
Call the list endpoint, which returns all Message Batches in your Workspace as paginated results. In the Anthropic Python SDK, a plain loop is enough, since the SDK requests additional pages automatically:

```python
import anthropic

client = anthropic.Anthropic()

for message_batch in client.messages.batches.list(limit=20):
    print(message_batch)
```

*Where do I download a batch's results?*
The Message Batch has a `results_url` property for this purpose. The Claude Console is a second route, available only if your organization's permissions allow it.

*Should I fetch the whole output in one go?*
Streaming is the recommended approach, because results can be large.

*What format do the results use?*
They arrive as `.jsonl`. Every line is a valid JSON object on its own and represents the outcome of one request. It contains the `custom_id` that you assigned to the request and a `result` object with a `type`. A successful line looks like this, with the message abbreviated:

```jsonl
{"custom_id":"my-first-request","result":{"type":"succeeded","message":{...}}}
```

*Which API version do the results follow?*
They use the API version of the request that created the batch.